The slash-command menu in Aiko's monorepo tool is built once when a session opens. After the agent moves into a package folder that has its own skills, the menu still shows the old entries, and her teammates restart the session to refresh it.

The TypeScript Agent SDK announces such changes with `SDKCommandsChangedMessage`, which has `type: "system"` and `subtype: "commands_changed"`. It is emitted when the set of available commands changes mid-session, such as when Claude Code discovers skills as the agent enters a subdirectory. Its `commands` array, typed `SlashCommand[]`, is the full updated list. Aiko should replace her cached list with it, not append to it.

```typescript
import { query } from "@anthropic-ai/claude-agent-sdk";

let commandMenu: unknown[] = [];

for await (const message of query({ prompt: "Work in the billing package" })) {
  if (message.type === "system" && message.subtype === "commands_changed") {
    commandMenu = message.commands;
  }
}
```